A settings screen should offer only the effort levels that the chosen Claude model accepts. The live answer for `low`, `medium`, `high` and `max` comes from the Claude Models API, which lists the levels under `capabilities.effort`. Support for `effort: max`, for example, is read at `capabilities.effort.max.supported`. This Anthropic Python SDK snippet gathers all four, after checking that `capabilities` is not `None`:

```python
m = client.models.retrieve("claude-opus-4-8")
if caps := m.capabilities:
    levels = {
        "low": caps.effort.low.supported,
        "medium": caps.effort.medium.supported,
        "high": caps.effort.high.supported,
        "max": caps.effort.max.supported,
    }
```